Uploading a Model Context Protocol (MCP) resource as a file places no MIME type restriction on the conversion step. That sets it apart from inline use, where `mcpResourceToContent()` throws `UnsupportedMCPValueError` when the Claude API doesn't support the type. In the Anthropic TypeScript SDK, the beta converter for the upload route, the one that takes every MIME type, is `mcpResourceToFile`. The example reads the resource through a connected MCP client named `mcpClient`.

```typescript
import { mcpResourceToFile } from "@anthropic-ai/sdk/helpers/beta/mcp";

const fileResource = await mcpClient.readResource({ uri: "file:///path/to/data.json" });
await anthropic.files.upload({ file: mcpResourceToFile(fileResource) });
```